**Decoding `0-<number>` values in HubSpot URLs**

A value like `0-136` in a HubSpot CRM path stands for an object type, in this case leads. Likewise `0-49` means emails, `0-48` calls, `0-47` meetings, `0-46` notes, `0-27` tasks, `0-19` feedback_submissions, `0-18` communications, `0-14` quotes, `0-8` line_items, `0-7` products, `0-5` tickets, `0-3` deals, `0-2` companies and `0-1` contacts. Code and name are interchangeable in the URL. The hubspot-api skill in Anthropic's claude-tag-plugins repository calls these codes object type IDs.

```
GET /crm/v3/objects/0-136
```